**Finance wants a monthly number before we turn on Claude Code Review everywhere. How do I get a realistic one?**

Run a small pilot on your own pull requests first.

1. Set a monthly spend limit for the pilot.
2. Pick a few representative repositories and enable Code Review on them, with **Review runs** (the setting for how often reviews trigger) on **Once after PR creation** or **Manual (@claude review)**.
3. Once several reviews have run, open claude.ai/analytics/code-review and choose the week or month that holds most of the pilot's reviews.
4. In the **Repository breakdown** table, note **Avg $/run** for each repository.

That figure, multiplied by the pull requests a repository opens per month, is your estimate. For **After every push**, multiply again by typical pushes per pull request.